**How do I get a list of every connector my organization has, and what order does it come back in?**

Use the List Connectors endpoint in the beta Organization API on the Claude Platform:

```
GET /v1/organizations/connectors
```

It lists the organization's Connectors, ordered by when each one was added. The most recently added Connector comes first, so the top of the response shows the newest additions and older ones follow. If you already know which Connector you want, a separate endpoint, Get Connector, fetches it by ID at `GET /v1/organizations/connectors/{connector_id}`.